A university's IT team runs a nightly job that labels Claude projects by department. Forty projects go through cleanly, and one keeps failing with `404`. The developer's first thought is to wrap the call in a retry loop.

The job uses project tags, a beta feature of the Claude Admin API (beta header `ce-project-tags-2026-10-09`). When a request for one particular project or one particular tag key returns `404`, the API can't find that project or tag key, and the thing to check is the ID. The response gives little extra help, since `404` errors have no `details` object. A retry is appropriate only for a project created moments ago; any other `404` for a project shouldn't be retried. The developer drops the loop, compares the ID in the job's configuration with the real one, and corrects a typo.